**`DISABLE_INTERLEAVED_THINKING` in Claude Code**

`DISABLE_INTERLEAVED_THINKING` was added in Claude Code 1.0.1, released on May 22, 2025. It gave users the option to opt out of interleaved thinking. Version 1.0.1 also improved how Claude Code referred to models by showing names specific to each provider: Sonnet 3.7 for Bedrock and Sonnet 4 for Console. It shipped on the same day as version 1.0.0.